Marta runs customer marketing for a chain of homeware shops, and her team keeps its customer data in Voyado. She already uses Claude for writing, and she wonders whether she can work with that data from Claude too.

The Claude marketplace lists a plugin for this purpose, called Voyado Customer Engagement. Its listing describes it in one line: "Access, analyze and build with your Voyado Customer Engagement data." The three verbs cover what Marta has in mind: reaching the data, examining it, and making something out of it.

To get started, she opens the listing at `https://claude.com/marketplace/plugins/voyado-customer-engagement` and selects the "Add to Claude" link, which opens in a new tab. The plugin is meant for people like Marta who have their own Voyado Customer Engagement data to work with.